An app registered in Microsoft's commercial cloud is not copied to its national clouds, so deploying the Claude Office add-in in a sovereign tenant means repeating the same registration steps elsewhere: `portal.azure.us` for US Gov, `portal.azure.cn` for 21Vianet. One thing carries over as is. The add-in's domain is identical in every cloud, so `https://pivot.claude.ai/msal-redirect.html` and `brk-multihub://pivot.claude.ai` remain the redirect URIs. The claude-for-msft-365-install plugin has GCC High, DoD and 21Vianet admins identify their cloud with the manifest key `graph_cloud`, set to `us-gov-high`, `us-gov-dod` or `china`.